**Timeline: four seasons of one committed eval**

This illustrative timeline follows a team whose Claude-powered meeting-notes app has an eval made with `/claude-api build-eval`.

**Winter.** The eval gets its baseline score. The team takes the recommended ending and commits it, reasoning that an eval pays off through reruns on new models, on new traffic and after prompt rewrites. Their purpose was to hill-climb, that is, to improve the score on the eval, so they continue with `/claude-api hillclimb`.

**Spring.** A new engineer clones the repository and finds no `report.html`, since the recommended commit gitignores it. She runs a `/claude-api` command, which extracts the skill's lite builder at `shared/evals/report/build-report-lite.mjs` along with the guides, and runs that script with `node` on `.claude/hillclimb/<flow>/`.

**Summer.** The bill draws attention. The team wants lower spend with no drop in quality, which is the job of `/claude-api cost-optimize`. A month later users say the notes arrive slowly. Shorter response time with quality held steady calls for a different command, `/claude-api latency-optimize`. Each is also the direct follow-on when an eval was built for that purpose in the first place.

**Autumn.** The team plans a move to a newer model and has not switched yet, so they run `/claude-api migrate`.

If they had chosen "Don't commit" in winter, the option meant for a one-off eval that nobody plans to rerun, the spring clone would have held no eval to work with.